https://devsupport.zoom.us/ and https://devforum.zoom.us/ are the two places the Zoom plugin's SDK logs reference sends developers who need help with Zoom SDK logs and tracking IDs. The first is for opening a support ticket, and the second is Zoom's Developer Forum, where a question can be posted. Either way, the reference says to include the tracking ID (on the web, the `x-zm-trackingid` response header value) and the relevant logs. The Zoom plugin is part of Anthropic's knowledge-work-plugins repository.